**Version history: what the Claude apps gateway accepts for Claude Desktop**

The Claude apps gateway runs as part of Claude Code (`claude gateway --config /path/to/gateway.yaml`), and it can serve configuration to Claude Desktop through the `desktop` block of a managed policy. The Claude Code version on the gateway server decides what that block may hold.

| Gateway server | Behavior |
| - | - |
| Before v2.1.227 | `chatTabEnabled` and `chatAdvancedFileAnalysisEnabled` were rejected at boot. |
| Before v2.1.232 | A fixed list of 11 feature-gate keys, such as `chatTabEnabled` and `disableAutoUpdates`, was accepted, and any other key was rejected at boot. |
| v2.1.260 or later | Supports `userPluginMarketplacesEnabled` and `userPluginUploadsEnabled`. |
| v2.1.281 or later | Supports `blockReadsOutsideWorkingDirectories`, `disableBypassPermissionsMode`, `configRecheckIntervalMinutes`, `sshClientPath`, the `required` value of `microsoftAuthBroker`, and the `continuousAccessEvaluation` field of a Microsoft 365 `managedMcpServers` entry. |
| v2.1.284 or later | Claude Desktop's model picker offers a 1M context option for listed models that can run with a 1M window. |
| v2.1.293 or later | Supports `sshTransport`. |
| v2.1.295 or later | Most keys from a newer Claude Desktop release need no gateway upgrade. |
| v2.1.300 or later | Any key starting with `selfHosted` fails at boot. |
| v2.1.321 or later | Most new sub-keys inside a known key need no gateway upgrade either. |

One row takes something away, and it needs action ahead of time. If a `desktop` block holds `selfHosted` keys, such as those for a self-hosted session host, remove them before upgrading to v2.1.300 or later, or the upgraded gateway won't start.

The 1M option in the v2.1.284 row is a model's `[1m]` variant. Models that qualify include Claude Opus 4.6 and later, Claude Sonnet 4.6 and later, and the Fable models.

Note the word "most" in the v2.1.295 and v2.1.321 rows: some newer keys and values still fail at boot on those versions.